**From a claimed work item to skills on disk and a tool list**

Given a work item `work` that your Python code already claimed and an SDK `client`, a few lines download the session's skills to `/workspace/skills/<name>/` and yield the tools for the session tool runner in self-hosted Claude Managed Agents (beta):

```python
from anthropic.lib.tools.agent_toolset import (
    AgentToolContext,
    beta_agent_toolset_20260401,
)

async with AgentToolContext(
    workdir="/workspace", client=client, session_id=work.data.id
) as env:
    # skills downloaded to /workspace/skills/<name>/
    tools = beta_agent_toolset_20260401(env)
```

The session ID comes from `work.data.id`. The resulting list is what `client.beta.sessions.events.tool_runner()` expects as `tools`, and the object doing the setup is `AgentToolContext`.